**Getting the last earnings call transcript**

To read what management said on a company's most recent completed earnings call, Claude first needs that call's identifier, the `key_dev_id`. It obtains the value from `get_latest_earnings_from_identifiers` and hands it to `get_transcript_from_key_dev_id`, which retrieves the transcript. No report writing may begin until this work is finished, because the step is marked mandatory. These instructions form Phase 2, Earnings Transcript Analysis, of the S&P Global plugin's `earnings-preview-single` skill in the anthropics/financial-services repository.